A verification loop is how a Claude Code session knows that work is actually done. You give Claude a check that it can run, such as a test suite, a build, or a screenshot comparison. Claude then iterates until that check passes. It doesn't stop after a single attempt, and a result that only looks plausible isn't accepted as finished.